A PowerPoint template skill that stands on its own needs the template file and a full set of instructions for using it. The layout below supplies both, with the deck stored as `assets/template.pptx` and every instruction written into `SKILL.md`.

```
[company]-ppt-template/
├── SKILL.md
└── assets/
    └── template.pptx
```

This is the structure required by ppt-template-creator, a meta skill (a skill that writes other skills) in Anthropic's anthropics/financial-services GitHub repository. It demands that the generated `SKILL.md` be self-contained, with no need to point back to ppt-template-creator.